**CMEK and data already in a Claude Platform workspace**

Customer-managed encryption keys (CMEK) with Google Cloud KMS leave a Claude Platform workspace's earlier data where it was: that data remains under Anthropic's key and is not moved to the customer's key. For that reason a new workspace is the ideal choice for CMEK. Whether new or old, the workspace has to be one that retains data.